The `external_key` events in Claude API organization webhooks (beta) are one signal of trouble with a customer-managed encryption key (CMEK) and shouldn't be the only one. Alert as well on the Messages API errors `cmek_key_disabled`, `cmek_key_network_blocked` and `cmek_key_unreachable`, and catch up on missed events at a regular interval. Either event can go missing, so your handler might see `external_key.failed` twice consecutively, or `external_key.recovered` without an earlier failure event.